A status that can appear early and carries no end date is a poor trigger for cleanup automation. Imagine a script that detaches the final workspace from a customer-owned bucket through the Admin API, sees the bucket's status change, and concludes that nothing more will be written. In the Enterprise Frontier Safeguards (EFS) beta that conclusion is unsafe, and the bucket and Anthropic's access to it should be kept for now. The status that the script saw is `draining`, displayed as **Draining** in the Claude Console.